If the first attempt ended in a refusal and the retry on a fallback model ended in a 400, check what the original Claude request asked for. The beta client-side fallback middleware sends those settings again, whether or not the fallback model can take them. One common culprit is the fast mode setting:

```
speed: "fast"
```

Anthropic's "Fallback with fast mode" documentation describes how to fix this case.